**Q: My manager wants to know how much our per-task Claude bill could rise if we chase speed. Can I cap that?**

You can. `/claude-api latency-optimize` asks whether cost per task can go up and offers three levels:

- **No extra cost** (the default): total cost per task stays at or below today's.
- **Up to double today's cost:** total cost per task stays within twice today's.
- **No cost limit:** latency is the priority, whatever it costs per task.

Each cap is measured on the total cost per task, not on individual changes. Under "No extra cost", a paid option counts only if savings elsewhere cover it. The limit you pick is never relaxed without your decision.